**Why does "View effective role" show up in the menu for some members but not for our Admins? Is it a bug?**

That's expected. On Claude Enterprise plans, "View effective role" shows the combined access a member gets from custom roles, so it appears only when two conditions are both met: the member's role is set to "Custom," and at least one custom role is assigned to them through a group. Members with a built-in role (User, Admin, Owner, or Primary Owner) take their permissions straight from that role, which leaves nothing to compute. If the option is missing for a member who is set to "Custom," check whether any of their groups has a custom role assigned.